**Comparison: Claude Code and Claude Cowork at Mercado Libre**

Mercado Libre deployed two Claude products to two groups of employees. Engineers received Claude Code first, and non-engineering teams later adopted Claude Cowork. All figures come from Anthropic's customer case study.

| | Claude Code | Claude Cowork |
|---|---|---|
| Users | Engineering organization | Finance first, then marketing, HR, legal, compliance, and the business and commercial teams |
| Typical work | Codebase migrations, automated code review, test generation, individual developer productivity | Monthly close, internal reporting |
| Reported result | Q2 2026, year over year: submissions up 110%, merged code up more than 100%, deployments up nearly 75% | Monthly financial close shortened by a third |

On the engineering side, the company had evaluated multiple AI providers before choosing, seeking one able to take on more of its operational burden autonomously and make its engineering team more effective. The Q2 2026 gains in volume came with fewer rollbacks than a year earlier, so quality rose at the same time.

For finance, the gain was partly timing. Previewing the close on demand, instead of waiting for month end, let the team notice changes like rising costs earlier and respond more quickly.

The case study gives two reach figures for Cowork. Its account of the spread beyond finance cites more than 26,500 people across those teams, with 78% active every week. A separate quote says Cowork "now reaches 31,000 employees—one of the largest enterprise deployments globally." Some procurement teams also built their own Claude-powered agents to handle supplier questions without involving IT.